**`policy_invalid` and `version_below_minimum`**

`"policy_invalid"` and `"version_below_minimum"` are two `error.type` values on `refused` `claude_code.managed_settings_resolved` events, which Claude Code v2.1.274 or later exports through OpenTelemetry. `"policy_invalid"` has two meanings: the managed settings contain an error that stops Claude Code from starting, or an admin source failed to load for a reason other than a denied read, so Claude Code can't check organization login or provider enforcement. `"version_below_minimum"` is broader than its name, because it covers a Claude Code version below `requiredMinimumVersion` and also one above `requiredMaximumVersion`.